About to link Claude to her company's Salesforce events, venue manager Noor pauses. She wonders whether she will have to hand her login to the assistant, and how the credential that keeps the link alive is stored.

Blackthorn answers both questions for Blackthorn Forge MCP, its MCP server that gives Claude tools for events run on Blackthorn's Salesforce-native package. The connection is made with Salesforce OAuth 2.0 + PKCE, and according to Blackthorn, Claude never sees the user's Salesforce password.

The second claim concerns refresh tokens, the credentials used to renew access after the initial sign-in. Blackthorn says these are encrypted at rest, that is, while they are stored. Both statements are Blackthorn's own, made in its listing in the Claude marketplace, where Noor would find the "Add to Claude" link.